**Q: Our hosting environment can't keep connections open for long, and SSE streams keep giving us trouble with MCP over HTTP. Has anyone in the MCP project addressed this?**

Yes. The Model Context Protocol proposal SEP-2322, Multi Round-Trip Requests (created 2026-02-03), reduces the HTTP transport's dependence on SSE streams. It names your situation as a reason: SSE streams cause problems in a lot of environments that cannot support long-lived connections. Previously, a server that needed to ask the client something during a tool call opened an SSE stream to send that request and later returned the tool result on it. The proposal says it reduces the dependence on SSE, which is not the same as removing SSE. Check the current MCP specification for the authoritative transport requirements.